`allowManagedHooksOnly` is the Claude Code key that serves as the separate control for command hooks. An organization needs it in view when planning a Bash sandboxing rollout, because command hooks run outside the file, host, and credential limits of the sandboxing policy. Bash sandboxing, required through managed settings, has the operating system restrict Claude's shell commands, and those restrictions do not extend to command hooks.